`message[:my_undocumented_property]` shows how the Anthropic Ruby SDK reads an undocumented property from a Claude API response: index the response object with a symbol that names the field.

```ruby
anthropic = Anthropic::Client.new
message = anthropic.messages.create(
  max_tokens: 1024,
  messages: [{role: "user", content: "Hello, Claude"}],
  model: :"claude-opus-5-6"
)
puts(message[:my_undocumented_property])
```

This works because response objects inherit from `Anthropic::Internal::Type::BaseModel`, which gives access to all fields, unknown ones included, through `obj[:prop]`.